Three blanks remain in the launch plan for a museum's audio-guide chatbot: the exact string that selects Claude Opus 5.6 in a Claude API request, the limits the model works within, and what it costs. The freelance developer building it has been guessing the string from the model's name and copying cost figures from an old project that used a different model.

All three answers are on one Anthropic page, the Claude Opus 5.6 overview at https://platform.claude.com/docs/en/models/opus-5-6/overview. It documents the model IDs, limits, and prices for Claude Opus 5.6. The developer should copy the model ID from there and base the museum's cost estimate on the prices listed for this model.

Two neighboring pages answer other questions: "What's new in Claude Opus 5.6" covers changes from Claude Opus 5.5, and the migration guide covers code changes.